An accountant named Helga asked for a monthly Claude total and received a long run of glued-together digits. The developer's script had joined the values as text instead of adding them.

The script reads the legacy Claude Enterprise report `GET /v1/organizations/analytics/cost_report`, using a key with the `read:analytics` scope. In each row of a time bucket's `results` array, `amount` and `list_amount` are JSON strings, not numbers, so they must be converted before summing. Both are in fractional cents: `amount` is post-discount and pre-credit, and `list_amount` is the list price before discount. `currency` is currently always `"USD"`.

`requests`, the count of API requests in the row's scope, is a number. It is null when `group_by` includes `cost_type` or `token_type`, and the count must then be read from the ungrouped response. New integrations should use `GET /v1/organizations/analytics/cost` in the Usage and Cost Analytics API.